**Decision Guide: Claude, Trip Concierge or the AUTONOMAD App?**

AUTONOMAD, a travel plugin in the Claude marketplace, says in its listing that flights, hotels and tours can be booked in one payment and changed when plans change, all from Claude. Some tasks carry conditions, however, and one is not offered through Claude at all. The questions below sort out which route fits, following what the listing says.

**Do you want to book flights, hotels and tours together?**
Use the plugin from Claude. Paying once for the combined trip is the feature that AUTONOMAD leads with.

**Have you already booked, and do you want to know whether anything has shifted?**
Claude can handle this too. Once a trip is booked, AUTONOMAD says, Claude can tell you what changed on it. The listing's example is a moved flight.

**Do you want Claude to rebook or cancel for you?**
Add Trip Concierge first. Trip Concierge is the AUTONOMAD addition that lets you ask Claude to rebook or cancel, and the listing says this works even mid-trip. Hearing about a change and acting on it through Claude are therefore separate things, and the second depends on Trip Concierge.

**Are you planning with friends who should vote and pay separately?**
Leave Claude for this one. AUTONOMAD's group trips, in which everyone votes and each person pays only their own share, are available only on the AUTONOMAD website and in its iOS and Android apps.